Together AI Skills is a plugin listed in the Claude marketplace at claude.com/marketplace/plugins/togetherai-skills. It provides Agent Skills for the Together AI platform. According to its listing, those skills span eight areas of the platform: inference, training, embeddings, audio, video, images, function calling, and infrastructure.